The value-creation-plan skill in the private-equity plugin of Anthropic's anthropics/financial-services repository says of acquisitions: "Add-on M&A is often the largest value creation lever — start the pipeline on Day 1". Add-on M&A means bolt-on acquisitions that add revenue and capabilities to the acquired company. The claim is qualified with "often", and it is the skill's stated reason for beginning the acquisition pipeline immediately.